**Telling apart 403 responses when reading a Slack workspace**

An HTTP 403 on a request for a Claude Tag Slack workspace does not identify the error by status alone, since four specific errors share that status. The response body distinguishes them in `error.details.error_code`, where the listed values are `organization_level_scoped_api_key_required`, `compliance_configuration_restricted`, `claude_tag_writes_not_enabled` and `api_key_scope_missing`. Those four codes, along with the general HTTP errors common to every method, can come from the beta Claude API endpoint Get Slack Workspace, `GET /v1/organizations/claude_tag/slack_workspaces/{id}`.